`CLAUDE_CODE_DISABLE_EXPERIMENTAL_BETAS`, when set, makes Claude Code send its mid-conversation system context block uncached. That block holds context that Claude Code appends during a conversation, such as file-change notices. Without the setting, Claude Code marks the block for caching on every provider and connection. Amazon Bedrock and its Mantle endpoint, Google Cloud's Agent Platform and Microsoft Foundry cache it as the Claude API does, as long as requests reach the provider's own endpoint.